**Our router picks between Haiku, Opus and Fable. Before I add `diagnostics` everywhere, can I get the full compatibility list?**

Cache diagnostics, which pinpoints where consecutive requests diverge when a prompt cache misses, is stable on the Claude API and on Claude Models on Google Cloud (Anthropic managed). The supported models, by family:

- **Haiku:** `claude-haiku-4-5-20251001`, `claude-haiku-5-5`
- **Sonnet:** `claude-sonnet-4-6`, `claude-sonnet-5`, `claude-sonnet-5-5`, `claude-sonnet-5-6`
- **Opus:** `claude-opus-4-5-20251101`, `claude-opus-4-6`, `claude-opus-4-7`, `claude-opus-4-8`, `claude-opus-5`, `claude-opus-5-5`, `claude-opus-5-6`
- **Mythos:** `claude-mythos-preview`, `claude-mythos-5`, `claude-mythos-5-1`, `claude-mythos-5-2`
- **Fable:** `claude-fable-5`, `claude-fable-5-1`, `claude-fable-5-2`

Check your router's exact IDs against these. The model is also one of the things the comparison covers, so a router that switches models between turns creates a divergence that diagnostics can report.